Two ways of getting packages into a `limited` Claude Managed Agents (beta) environment call for different settings. When the agent installs them while running, put just the registry hosts it needs in `allowed_hosts`. When they are listed in the environment's `packages` setting (`Packages` in C# and Go), the package manager hosts must be opened. That also exposes all repositories and paths on `bitbucket.org`, `gitlab.com`, and `github.com`, which accept content from anyone and file uploads from sandbox code. The switch is `allow_package_managers` (Java, PHP: `allowPackageManagers`; C#, Go: `AllowPackageManagers`), and outside the `packages` case it should stay `false`.